At an e-commerce company, Callum maintains an in-house add-on for Claude Code. He wants it to see only what remains after developers' own add-ons have had their turn, but it keeps running ahead of them.

These add-ons are mods, plugins that run code inside Claude Code. Claude Code fires an event at set points, such as before a tool runs, and passes it to each mod in turn. A directory mod that counts as the organization's runs before users' mods by default.

To choose the position, Callum lists the mod's id in managed settings. The id is the plugin name, `@`, and the marketplace name:

```json
{
  "appendPlugins": ["acme-guard@acme-tools"]
}
```

`appendPlugins` runs his mod after every user's mod, so it sees only the events they pass on, in the form they pass them. `prependPlugins` runs it before them. That list should also name `sec-default@builtin` to keep Claude Code's built-in policy guard.